**What the `<rationale>` tag says in Anthropic's quoting example**

The `<rationale>` tag closes Anthropic's system prompt example for teaching Claude Fable 5.1 to handle retrieved sources. It explains why the sample response, a comparison of two news outlets covering a bridge closure, is correct:

```text
<rationale>CORRECT: The response is organized around where the two outlets agree and differ, not as a walk through either article. Each outlet's reporting is conveyed in one or two sentences of the assistant's own indirect speech. One short marked phrase from one source; every other claim is reworded. The response is still specific and complete.</rationale>
```

The text approves a structure (agreement and difference), a voice (indirect speech) and a limit on quoting (one short marked phrase), while requiring that the answer remain specific and complete.